**We use Claude Code on Vertex with telemetry turned off. I assumed that locks us out of streaming tool execution and the double-left-arrow shortcut for agents. Correct?**

That assumption is out of date for both features. Claude Code 2.1.154, released on May 28, 2026, made streaming tool execution always enabled. It had previously sat behind a feature flag, and the change explicitly included Bedrock, Vertex, and Foundry as well as setups with telemetry disabled. The same release made the `←←` shortcut, which opens the agents view, work on Bedrock, Vertex, and Foundry and with telemetry disabled. Your combination of Vertex and no telemetry was covered in both cases, so check with `claude --version` that you have 2.1.154 or later.